**Hourly rate limits on the routine fire endpoint**

The experimental Claude Code routine fire endpoint, which starts runs of routines (saved configurations on Claude Code on the web), applies two hourly limits. Each routine accepts up to 30 fires per hour, where a fire is a trigger of a run. That allowance is shared among API fires, the **Run now** button in the web UI, and one-shot re-arms. Separately, each account can make up to 100 API fires per hour across all of its routines. Rate limits might change while the API is experimental.